The director of a language school is deciding whether a form tool in Claude is worth showing to his staff, and he asks what kinds of work it does. Jotform's listing in the Claude marketplace groups the connector's uses into three.

The first is creating forms with natural language. One example fits his placement testing: "Create a language proficiency quiz with 20 multiple-choice questions and automatic scoring." The second is editing existing forms, shown by a prompt that opens a "Job Application" form and adds a required LinkedIn profile field and an optional portfolio URL. The third is reviewing and analyzing submissions, as in "Summarize the latest customer feedback responses and identify the most common feature requests." His teachers could use the first for quizzes, his hiring manager the second, and his front office the third.